**Briefing: Claude Enterprise user management through the Admin API**

Anthropic's Claude changelog carried an entry on July 14, 2026, titled "Manage Claude Enterprise members with the Admin API." The entry is labeled Beta, and the beta is open to every Claude Enterprise organization. An API, or application programming interface, is a way for one piece of software to send requests to another, and the Admin API is the one that handles these administrative tasks for a Claude Enterprise organization.

The changelog files the feature under the Claude product, the IT and admins department, and the Enterprise account type. Its stated purpose is that IT can now onboard and offboard people from its own systems. Onboarding means bringing a person into the organization, and offboarding means taking that person out of it.

The operations on members are four in number. An administrator's code can list the organization's members, find a single member by email address, change a member's role, or remove someone. Invites are covered by two operations: the API can send an invite and can withdraw one.

Sending an invite supports onboarding, and removing a member supports offboarding. Withdrawing an invite undoes one that was sent. As of the July 14, 2026 announcement, all of these member and invite operations belong to the beta.